More detailed directions about how to reason don't necessarily produce better reasoning. A developer who scripts every stage of a database query review for Claude Opus 4.6 supplies the path that a person would take, and the model frequently reasons beyond that path on its own. For this reason, prompts for current Claude models (including Claude 4.6 and later and Claude Haiku 4.5) often do better with a two-word request such as "think thoroughly." The technique is to prefer general instructions over prescriptive steps.